Customers of a genealogy service submit a family name and a pile of notes, then close the browser and expect a report later. To support this, the developer has started sketching a home-made agent loop, background workers and servers to keep each job running while nobody is watching.

Claude Managed Agents matches this shape of work. It is a pre-built, configurable agent harness that runs in managed infrastructure, and it is best for long-running tasks and asynchronous work. The family-history job is both: it takes a long time, and the customer is not waiting on the line. Instead of writing the harness and hosting it, the developer configures the one that is provided.

Anthropic's other way to build with Claude, the Messages API, offers direct model prompting access. It would be the better pick if the service needed a custom agent loop or fine-grained control over each step.